# Worked example: rewriting an AWS KMS key policy without losing access to existing data

A platform engineer is tidying up access to an AWS KMS key that serves as a customer-managed encryption key (CMEK) for Claude Platform. The key already protects data. It is attached to one workspace today and was attached to another one earlier.

She starts by printing the current policy:

```bash
aws kms get-key-policy \
  --region <REGION> \
  --key-id <KEY_ARN> \
  --policy-name default
```

Her first draft takes Anthropic's access out of the key policy and grants it through IAM instead. That draft would fail CMEK verification, because Anthropic's role needs its access written in the key policy itself. She restores the grant there.

Replacing the policy raises a second issue: Anthropic must still be able to decrypt the data that the key has already encrypted. She adds this statement to the replacement:

```json
{
  "Sid": "AllowAnthropicCMEKDecryptExistingData",
  "Effect": "Allow",
  "Principal": {
    "AWS": "arn:aws:iam::915198916910:role/anthropic-cmek-client-us"
  },
  "Action": "kms:Decrypt",
  "Resource": "*",
  "Condition": {
    "StringEquals": {
      "kms:EncryptionContext:anthropic:compartment_uuid": [
        "<CURRENT_COMPARTMENT_UUID>",
        "<EARLIER_COMPARTMENT_UUID>"
      ]
    }
  }
}
```

The array has two entries because the condition must list the compartment ID of every workspace the key is attached to now or was attached to before. Listing only the current workspace would leave the earlier one out.

After applying the new policy, she runs `get-key-policy` again to read back what AWS KMS has stored and confirms that the statement and both compartment IDs are present.